**Worked example: matching a sharing task to the ShipStatic plugin**

Suppose a person has finished writing a page in HTML, the markup language used for web pages, and wants a colleague to see it. The person looks through the plugins in the Claude marketplace and reaches the entry called ShipStatic. Three questions help decide whether that entry is relevant.

The first question is whether the plugin's stated job fits the task. The person holds HTML and wants something to send. According to the ShipStatic listing, a user uploads HTML and receives a shareable link, which the listing words as "Upload your HTML and get a link to share." The input and the output both line up with what the person needs.

The second question is who built it. The marketplace entry answers with "Made by ShipStatic", so the maker shares its name with the plugin.

The third question is whether the entry carries any mark from Anthropic. It does, since the words "Anthropic verified" appear on the listing.

If the colleague later asks which tool was under consideration, an accurate reply is that it was ShipStatic's own plugin, marked "Anthropic verified" and listed at https://claude.com/marketplace/plugins/shipstatic.